**Worked example: an async call that spans a compaction**

An application on the Claude Messages API runs a long build as an async tool, a call that can keep running while the conversation continues. It uses compaction at a token threshold (the `compact_20260112` edit), context editing and preserved thinking.

1. Claude calls the build tool, and the application sends a running result to report that the work is in progress. This is new content at the end of the conversation, so it passes the preserved thinking prefix check.
2. The conversation grows, and `clear_tool_uses_20250919` clears tool results. The build call and its results aren't cleared. That edit leaves async calls and all their results alone, both now and after the build ends.
3. A response ends at a `compaction` block while the build is still running. The application would normally discard the earlier messages. Here it keeps them, so that the call can still accept results.
4. The developer considers trimming the build call from the history. After a compaction summary, dropping or editing a call that was still running, or its latest result before that point, can fail the prefix check. The consequence of a failure varies by model. The history stays unchanged.
5. The build finishes, and its late result is sent right after the response that ended at the block. It passes the prefix check, but it can invalidate the prompt cache from the call's latest result before the block on. A similar cost can follow an empty or omitted response, in that case from the previous result on.
6. The call has now ended, and the application still retains the messages from before the block.